Partway through a session on his podcast app, Emeka wants to look at the simulated phone himself. Claude is busy editing files, and he would rather not ask it to launch the app again just to bring up the view.

He can open the iOS Simulator pane by hand. This pane, a public beta in Claude Code Desktop on macOS, shows an app running in Apple's iOS Simulator next to the conversation and normally opens on its own when Claude runs the app. To open it manually, Emeka selects **iOS Simulator** in the session's title bar or in the side panel. A condition applies: this works once the session has a simulator attached or Claude Code detects iOS app work.